Before leaving for lunch, Tomasz, a backend engineer, wants Claude Code to work on a refactor by itself. He worries that a self-continuing session would never stop and asks a colleague what would end it.

He is thinking of `/goal`, the Claude Code command that sets a completion condition and has a model check it after every turn. A goal clears automatically in three cases:

* The condition is met.
* The evaluating model judges the condition impossible to satisfy.
* A turn fails on an error that Tomasz has to fix himself.

He can also end it by hand before it resolves:

```text
/goal clear
```

A cleared goal therefore doesn't always mean success. When Tomasz returns from lunch, the goal may also have cleared because the condition was judged impossible or because an error needs his attention.